A developer who finds Claude Sonnet 5.5 thinking more than a task warrants might add a line to the system prompt requesting shorter reasoning. That request can't be counted on: on this model, asking for less thinking in the system prompt doesn't dependably produce it. The control that does the job is effort, and selecting a lower effort level is the recommended fix.